**Restoring customer tokens revoked by a workspace archive**

Whether a customer held a refresh token determines how their access is restored after a workspace archive revokes their OAuth tokens. Those who had one go through the "link again" procedure. Those who had none just "approve again," passing through the same approval as at first linking while staying linked. Both paths come after the app has a new default workspace. In Linked billing, part of the Claude Platform OAuth beta, this is the recovery for archiving the app's earlier default workspace too soon.